Weeks ago, sales manager Lorenzo asked Claude in a chat to compile a competitor digest every morning. He has since deleted that chat, yet the digest is still produced daily. His admin guesses that the company's automatic cleanup period will eventually catch it.

It won't. In the new unified Claude experience (Chat and Cowork unified, on Enterprise plans), custom data retention doesn't cover scheduled tasks or their runs. That includes tasks created from a conversation, which keep running after the conversation is deleted.

To stop them from running, the admin turns off Scheduled tasks in Organization settings. The setting reaches well beyond Lorenzo's digest: when it is off, scheduled tasks that execute remotely are disabled for the organization, and users can't create new scheduled tasks in the cloud.